A developer of a recipe-planning app maintains an internal wiki entry for each platform feature the team uses: what it does, how data is retained, and which outside companies are involved. She has just connected Claude to a private ingredients server and needs to fill in the entry.

The feature is MCP tunnels on Claude Platform, which link a workspace to private Model Context Protocol (MCP) servers. For retention, she records that tunnels are not eligible for zero data retention (ZDR) and are a research preview.

The tunnels' security model supplies the data-flow boundary and subprocessor details. Cloudflare provides the outbound transport and acts as a subprocessor for this research preview. It cannot read MCP request or response payloads. It does receive the egress IP address of the host running the cloudflared connector, a cloudflared host fingerprint, connection timing and byte-volume, and the tunnel's `*.tunnel.anthropic.com` subdomain.